A platform engineer named Tomás is preparing his team's monorepo for Claude Code. He has found eight ways to tune it and worries that choosing one rules out the others, or that he must adopt the whole set at once.

Neither concern applies. Claude Code's settings for large codebases are independent of each other, and they layer instead of replacing one another. The eight are per-directory CLAUDE.md instruction files, `claudeMdExcludes`, `Read` deny rules in `permissions.deny`, a code intelligence plugin, `worktree.sparsePaths`, `--add-dir` or `additionalDirectories`, per-directory skills, and a plugin in an internal marketplace.

Tomás applies whichever ones fit his repository. He might combine per-package CLAUDE.md files with deny rules for build output and skip the rest. He should first decide where people will launch `claude`, because the starting directory determines where the settings files live.